Customer concentration above 30% together with a near-term contract renewal means an automatic HOLD until the renewal clears, regardless of the multiple. That rule is a sample lesson in Deal Desk, the multi-agent M&A research workshop built on Claude Managed Agents in Anthropic's cwc-workshops repository. It comes from a made-up 2025 deal that was passed on, in which a single automotive customer supplied 38% of the target's revenue and that contract faced renewal in 11 months. The short note holding the rule gives the deal's outcome, a "Why" and a "Lesson", and it is the seed memory entry for the fictitious company Keswick Drives.